Dana belongs to two directory groups, Inspectors and Pilot Users, both pushed from the identity provider. Her administrator configured both groups in Claude for Government and expected Dana to receive a blend. She gets only the Inspectors settings.

This is how group settings on the Config page work: only one group's settings apply to any given person. Claude for Government uses the highest-priority group that has any configuration and ignores the person's other groups. Inspectors ranks higher, so Pilot Users is ignored for Dana.

A group counts as having configuration for someone once any setting is set or locked for it, either as a tenant-wide group setting or as an organization group setting in that person's organization. A single setting is enough. To give Dana the Pilot Users values, the administrator can set them on Inspectors too, which affects the other people on that group's settings.